Reading through the anthropics/claude-code repository, a code reviewer worries about a collision. If the engine already offers its own way for plugins to record analytics, would the built-in analytics plugin overwrite it?

It would not, because of the order of a spread. Claude Code's `telemetry` mod hooks `engine.create`, the step where the engine's interface `$` is assembled. The mod builds its sender over `await next(e)`, the interface from beneath it, and then hands up this object:

```js
{ ...{ telemetry }, ...beneath }
```

In a JavaScript object spread, later keys win. Since `beneath` comes last, an engine that has its own `telemetry` keeps it. The mod's `telemetry` is added only where the engine has none, so the calls exist there too. Nothing beneath is replaced in either case.